**Reference content and task content in Claude Code skills**

Reference content and task content are the two types of material found in a Claude Code skill, which is a `SKILL.md` file of instructions that extends what Claude can do. Reference content is knowledge that Claude applies to the work in progress. Task content is a step-by-step procedure for one specific action. A skill file may hold any instructions, and considering how you want the skill to be invoked helps you choose what to put in it.